If a hook blocked a tool call's result or the end of a turn in Claude Code v2.1.307 through v2.1.311, the OpenTelemetry event `claude_code.safety_event` labels it with the category `"hook_review"`, and the `hook_event` attribute gives the detail. A check made by a hook such as `PreToolUse` or `PermissionRequest` gets the plain category `"hook"` instead. For that one, consult `reason_code` (for example `"hook:PreToolUse"`) along with `hook_event`. Sessions on v2.1.312 or newer produce no safety events, and there is no setting that enables them.